When reviewing which API paths lack HIPAA eligibility and zero data retention (ZDR) eligibility in Claude Managed Agents, a beta product, a developer has three to note. The ZDR side has an exception, which is self-hosted Managed Agents under Legacy ZDR, and the HIPAA side has none listed. The applicable endpoints are `/v1/environments`, `/v1/agents` and `/v1/sessions`.